**Q: I'm new to programming and curious where people think it's heading. What future does Headstart's Nicole Hedley picture?**

Hedley, co-founder of the AI-native software development company Headstart, envisions AI handling implementation details so that humans can focus on high-level problem solving and innovation. In Anthropic's case study on Headstart she said: "I have this picture of the AI coding and people doing the fun stuff like having conversations, solving problems, and whiteboarding." She also believes the development paradigm will shift, potentially eliminating traditional coding environments. Her question on that point was: "If the AI is truly coding, it doesn't need a coding editor, so what does that look like?" These are her expectations about the future.